During a tidy-up of a ticket-triage tool's Google Cloud project, an engineer finds role grants for an identity that nobody on the team remembers creating. He is inclined to delete them along with other leftovers.

Before deleting anything, he should check whether the identity is the project's Claude service agent. The tool calls Claude Models on Google Cloud (Anthropic managed), the Anthropic-run Claude API reached through a Google Cloud project. Setup requires enabling the `claude.googleapis.com` service, and enabling it creates a service agent, an identity made for the project by that step and not by a team member.

The service agent's role grants must stay in place. If they are removed, Claude Models on Google Cloud (Anthropic managed) stops working in that project, and the triage tool's calls go down with it. He excludes those grants from the cleanup.